# Troubleshooting: a Claude Agent SDK custom tool is not wired up or not pre-approved

A custom tool is a function of yours that Claude can call, served from an in-process MCP server built with `createSdkMcpServer` (TypeScript) or `create_sdk_mcp_server` (Python). Work through these checks in order.

**Did the server reach `query`?** Creating the server is not enough. It has to be passed in the `mcpServers` option, spelled `mcp_servers` in Python.

**Is the tool in the allowed list?** Pre-approval comes from listing the tool's fully qualified name in `allowedTools`, or `allowed_tools` in Python.

**Is the name built correctly?** The convention is `mcp__{server_name}__{tool_name}`, with double underscores between the parts. `{server_name}` is the key under which the server appears in `mcpServers`. A `get_temperature` tool registered under `weather` is therefore `mcp__weather__get_temperature`. When the key contains characters such as `.` or spaces, replace them with `_`, so the key `my.weather` is written `my_weather`.

**Was a second tool added later?** On a server with several tools, list each one individually or use a wildcard. `mcp__weather__*` covers every tool that the server exposes.

**Does the loop read the result?** Compare with this TypeScript version, where `weatherServer` is the value returned by `createSdkMcpServer` and contains `get_temperature`:

```typescript
import { query } from "@anthropic-ai/claude-agent-sdk";

for await (const message of query({
  prompt: "What's the temperature in San Francisco?",
  options: {
    mcpServers: { weather: weatherServer },
    allowedTools: ["mcp__weather__get_temperature"]
  }
})) {
  if (message.type === "result" && message.subtype === "success") {
    console.log(message.result);
  }
}
```

Output is logged only for a message of type `"result"` with subtype `"success"`.